**Decision guide: does the Infobip Documentation plugin fit your question?**

A person working with Infobip in Claude can compare their need with what the Claude marketplace listing for the Infobip Documentation plugin offers. The checks below follow that listing.

**Is the answer likely to be in Infobip's docs?** The plugin exists to let users search and browse Infobip docs from Claude. A question that Infobip's documentation addresses falls within that purpose.

**Which kind of document would hold the answer?** Release notes, setup instructions, API guides and product documentation are the four types of Infobip content that the plugin lets users find, browse and reference directly from Claude. Someone configuring an Infobip product would look to the setup instructions, while a developer writing code against an Infobip API would look to the API guides.

**What type of question is it?** According to its listing, the plugin is useful for getting fast answers to three types of question: product questions, technical questions and implementation questions.

**How many tools come with it?** The listing shows one tool for Infobip Documentation, and its name is `explore`.

**Where is it found?** When these checks match the need, the plugin's page on the Claude marketplace is claude.com/marketplace/plugins/infobip-documentation, where the listing shows an "Add to Claude" link.